**Glitches in an uncommon terminal**

Helga, an embedded systems programmer, uses a niche terminal emulator with a heavily customized configuration. Claude Code's flicker-free mode draws oddly there, and she wants to know whether that is expected and whom to tell.

The mode is fullscreen rendering, and it is a research preview feature of the Claude Code CLI. It has been tested on common terminal emulators, so rendering issues can turn up on less common terminals or unusual configurations like hers.

She has two ways to report the problem:

- Run `/feedback` inside Claude Code.
- Open an issue on the claude-code GitHub repo at https://github.com/anthropics/claude-code/issues.

In either case the report should include the terminal emulator's name and version. In the meantime, `/tui default` switches her back to the classic renderer.